In-document editing across four applications (Word, Excel, PowerPoint, and Outlook) is one of the topics that Anthropic's Cowork team teaches under the heading "Use Cowork wherever your work lives". The topic belongs to "Cowork Workshop: Foundations", a one-hour introduction to Cowork, Claude's mode for multi-step work. The product that supplies this editing is Claude for M365.